Artifacts is a feature of Gumloop, the AI agent platform listed on the Claude Marketplace as "Powered by Claude." According to the listing, it takes what an agent produces and turns that output into one of three forms: versioned files, live dashboards and interactive tools. It appears among the platform's capabilities alongside collaborative agent building and company-wide controls.